Claude Cowork's built-in browser runs the same safeguards as Claude in Chrome, including checks that review Claude's actions against what the user asked for. The safeguards address prompt injection, in which instructions hidden in a page try to redirect Claude. Anthropic says the measures "meaningfully reduce the risk but can't eliminate it," and for that reason it recommends starting on sites the user trusts.